A session budget in Claude Managed Agents (beta) limits cost in a session with async tools, but it doesn't cut spending off at the exact cap. When the cap is reached, new calls don't run. Scripts that are open, together with their open calls, can continue, and they add to the list cost until they end. A call that the developer allows at the cap still runs. The budget amount is given in cents, so "500" means $5.